Rafael serves as treasurer for a community art collective that holds its funds in a shared crypto wallet. At meetings, members glaze over when he reads out long addresses and amounts, and he wished he had something easier to look at on screen.

The Etherscan connector for Claude offers an optional interactive dashboard. According to its listing in the Claude marketplace, the dashboard renders wallet, transaction, token and contract results as a clean visual card. The connector's tool list includes one named `render_etherscan_widget`. Because the dashboard is optional, Rafael can use the connector's lookups without it on ordinary days. For a meeting, he can ask Claude to look up the collective's wallet and show the result as a card, which members can view instead of listening to a string of figures.